A teammate who only needs to read a Claude project's contents, knowledge and instructions and chat in it, without changing anything, should be given "Can view". One who will change the instructions or knowledge, update member settings and actively contribute needs "Can edit". That higher level also allows adding project tags on Enterprise plans; every user in the organization can see tag names and values, so sensitive information doesn't belong in them. These levels apply when sharing classic projects on Team or Enterprise plans.